Every URL in a shipyard's identity-provider metadata names an internal host, so members can't sign in to the dry-dock planning MCP server from Claude Enterprise. The provider already has a route named `auth` through the MCP tunnel, no clients on the shipyard's network read the metadata, and the developer can edit it.

Split metadata fits: `/.well-known/oauth-authorization-server` lists each hostname by caller.

```json
{
  "issuer": "https://auth.abc123.tunnel.anthropic.com",
  "authorization_endpoint": "https://sso.example.corp/authorize",
  "token_endpoint": "https://auth.abc123.tunnel.anthropic.com/oauth/token",
  "registration_endpoint": "https://auth.abc123.tunnel.anthropic.com/oauth/register",
  "code_challenge_methods_supported": ["S256"]
}
```

`issuer` and the token and registration endpoints use the route's tunnel hostname, for Claude. `authorization_endpoint` uses a hostname that browsers can reach, since they can't load a tunnel hostname. `S256` stays in `code_challenge_methods_supported`. The MCP server's `/.well-known/oauth-protected-resource` also has to point `authorization_servers` at the new `issuer`, and other applications that validate `issuer` need checking.